**The Figma plugin for Claude Code**

The Figma plugin is listed in the Claude plugin marketplace on claude.com. Its stated purpose is to bridge the gap between design and development, and it does this by connecting Claude Code directly to a user's Figma design files.

The marketplace listing describes four things the connection allows. A user can access design context, extract component information, retrieve design tokens, and translate designs into code. The listing characterizes the result of that translation as "production-ready code with pixel-perfect fidelity," which is the listing's own description of the plugin's output.

Four key features are named for the plugin:

1. **Structured design data.** The plugin extracts layout, typography and colors from Figma frames.
2. **Variables and tokens.** It fetches the design variables and design tokens held in a design file.
3. **Component mapping.** It maps Figma components to an existing codebase. The mechanism for this mapping is called Code Connect.
4. **Visual references.** It captures visual references that are used for validation.

The first two features read information out of Figma. The third relates Figma components to code that a project already contains, and the fourth supports validation rather than extraction or mapping.

Two Figma environments are supported. The plugin works with Figma's cloud server, and it also works with the Figma desktop app.